**Q: I'm assuming that in Claude Enterprise I need one list of blocked sensitivity labels for the Microsoft 365 connector and separate ones for the Excel, Word, PowerPoint, and Outlook add-ins. Correct?**

No, you need only one. In Claude Enterprise, a single list of blocked Microsoft Purview sensitivity labels covers both the Microsoft 365 connector and the Claude add-ins for each Office app. An Owner builds that list by connecting the organization's Microsoft Entra tenant in Organization settings and picking the labels. A shared list doesn't mean total coverage, however. Anthropic, which announced the feature on December 9, 2026, notes that label blocking depends on the labels Microsoft reports and doesn't cover all files or surfaces.